A small team building a grant-proposal drafter has a tight testing budget. Told to begin their Claude cost search with the strongest plausible model tier, they ask how much that start can cost them.

The first probe of the model × effort staircase walk is budget-bounded, because low effort is the top tier's cheapest cell. The exposure comes if it fails. The walk then steps right to higher effort along the top row, and until something passes the quality floor there is no incumbent, the passing cell whose cost caps later probes. That stretch is cost-unbounded by construction. It is the price of the regime test, which shows whether the eval is within the models' reach. After the first pass, the team steps only into cells projected to cost less than the incumbent.